**k3s with kube-router: does the egress mode cover ICMP?**

*Running self-hosted Claude Managed Agents on k3s. Would picking the strictest `egress.mode` also stop pings from sandboxes?*

The mode won't help if your network plugin lets pings bypass network policies, and kube-router in k3s is one plugin that does. On a cluster like that, code running in a sandbox can place data in a ping and send it to any address. This holds whichever `egress.mode` you set in `cma-values.yaml`: `closed`, `gateway`, or `publicInternet`.

kube-router is only an example, and other Kubernetes network plugins can behave the same way. Test your own cluster by pinging one sandbox pod from another. If the ping is answered, block pings on each sandbox node.